**Tool use with Claude (course module)**

"Tool use with Claude" is a module of the Claude Academy course "Building with the Claude API". After Introducing tool use and Project overview, its lessons are Tool functions, Tool schemas, Handling message blocks, Sending tool results, Multi-turn conversations with tools, Implementing multiple turns, Using multiple tools, Fine grained tool calling, The text edit tool, and The web search tool. The module concludes with the "Quiz on tool use with Claude".